Two bugs sit side by side in a pet-grooming salon's tracker. In the first, the appointment function receives arguments in the wrong shape. In the second, the end-of-chat summary that Claude Sonnet 5.6 writes for the front desk won't parse. The developer hopes that one switch fixes both.

The Claude API treats these as separate jobs with separate features.

For the function arguments, use strict tool use. Putting `"strict": true` in the tool definition makes each completed call match that tool's `input_schema`, the JSON Schema for its parameters.

For the summary, use structured outputs. A JSON schema sent in `output_config.format` gets a response that follows it. The JSON is in the last `text` block when `stop_reason` is `end_turn`; under other stop reasons it can be missing or incomplete.

One feature shapes tool calls, and the other shapes the response itself.